A compaction on the Messages API produces a summary of the conversation and then a reply, and each is priced by the size of its own prompt. Anthropic priced its October 21, 2026 test on Claude Haiku 5.5 this way, from the `usage` fields at list prices. On that model, prompts over 100,000 tokens fall under long context prices, so the summary's prompt and the reply's prompt are each checked against that size separately.